An Admin API key will not work for managing service accounts inside a Claude API workspace. The caller needs an OAuth access token carrying the `org:admin` scope, issued through a workload identity federation rule or this command:

```
ant auth login --scope org:admin
```

With that token, `GET` and `POST` on `/v1/organizations/workspaces/{workspace_id}/service_accounts` list and create memberships, while `GET`, `POST` and `DELETE` on `/v1/organizations/workspaces/{workspace_id}/service_accounts/{service_account_id}` get, update and delete one. These are the beta List, Create, Get, Update and Delete Service Account Workspace Member endpoints.